`requests`, a field on each row of the legacy Claude Enterprise report `GET /v1/organizations/analytics/user_usage_report` (API key scope `read:analytics`), is the number of API requests in that row's scope. Its type is a number or null. The meaning shifts for sandbox or code-execution events: there it counts execution spans rather than HTTP requests, and such rows surface with `product: null`.